**How do I wire up a "message the user" tool alongside async tools? Can I add it once the first slow job starts?**

Don't add it midway. Put it in `tools` on the conversation's first Messages API request, just as you do with the wait tool that Claude calls when it has nothing else to do or say until a result arrives.

Then explain its use in the system prompt, covering two cases. When Claude reports on one call and then waits for another call that you answered with `status: "running"`, it should send the report through the tool. When no call is running, it should reply in ordinary text. For example:

```text
Use send_to_user to report on a call while another call is still running.
When no call is running, reply in ordinary text.
```